**Q: In the Canopy spec, if I delete a sprint, do its issues get deleted too?**

No. The Canopy build plan (prompts/canopy/BUILD_PLAN.md in Anthropic's archived riv2025-long-horizon-coding-agent-demo repository) says that deleting a sprint moves all of its issues to the backlog. Completing a sprint works differently: incomplete issues go either to the backlog or to the next sprint, and the sprint's velocity is auto-calculated on completion. Earlier in the lifecycle, a sprint is created with a name, a goal and optional dates, and starting it activates the sprint and sets its start date. Name, goal and dates can also be edited.